**Does the shared key stop working when engineers get their own logins?**

It keeps working. On a self-hosted Claude Managed Agents server, anyone who holds the shared server API key still has administrator access, the same as the `admin` role, after individual identities are introduced. What changes is that people and services no longer all have to use that key, because each can call with a token from your OpenID Connect (OIDC) identity provider. The feature that provides this is single sign-on.